**The 256-tool ceiling for a Managed Agents agent**

No more than 256 tools can be given to a single Managed Agents agent, and that cap applies to the combined total over every toolset. Built-in agent tools, MCP toolsets and custom tools are all declared in one place: the optional `tools` body parameter of Create Agent in the Claude API. Each configuration is an element of that array. Create Agent is `POST /v1/agents`, a beta endpoint whose requests must carry `anthropic-beta: managed-agents-2026-04-01`.